**Q: At the budget cap, what makes the server actually end a script?**

For Claude Managed Agents (beta) sessions with async tools, watch two cases.

A script's first new call at the cap gets an error. If the script makes another call after that error, the server ends it once its open calls have results.

Scripts that the server paused because the agent has a lot of unread output are ended once none of that thread's calls runs or waits on you. To keep them, raise or remove the budget before any open call on that thread gets a result. For a call that waits on you, change the budget before answering.

Separately, scripts end when a thread's only running calls are MCP Tasks (long-running MCP calls).